`anthropic-user-profile-id` names a customer on a Claude API request, but by itself it doesn't move the charge to that customer when the request is authenticated with your API key. In Linked billing (Claude Platform OAuth, beta), a request intended for a customer can go out with the operator's key in place of the customer's OAuth access token. If it carries this header without `bill_to: "user_profile"` in `billing_policy`, Anthropic bills the app operator. The result is identical when both the header and `bill_to` are absent.